**Beta header and body field pairs in Claude Code**

A beta header and body field pair is how Claude Code requests a capability that adds fields to the request body: a value in the `anthropic-beta` header travels together with the new field. An LLM gateway breaks the pair, and causes `400` errors, if it removes the header but passes the body, or if it forwards an Anthropic-format body to an upstream that uses a different schema. Rewriting or redacting bodies for content inspection has the same effect as stripping, so a gateway should inspect requests without modifying them.